**Q: I want to silence one noisy Datadog monitor for a while. Am I right that I should create a downtime for it through the API?**

Yes. According to the Datadog REST API endpoint reference in the datadog-api skill of Anthropic's claude-tag-plugins repository, a scheduled downtime suppresses monitor notifications, and a v2 downtime is the documented way to mute a single monitor. Point it at your monitor by setting the `monitor_identifier` attribute like this:

```json
{"monitor_id": <id>}
```

Use the v2 path, `/api/v2/downtime`. The v1 `/api/v1/downtime` endpoints are deprecated. The older `POST /api/v1/monitor/{id}/mute` call still responds, but it is legacy and has been removed from the API reference, so the v2 downtime is preferred.